# Configuration review: a Claude Tag bundle's domain entries

A teammate asked for a review of three domain entries in a Claude Tag bundle. The channels run in an Anthropic-hosted environment, and Agent Proxy applies the entries to requests from Claude's sandbox.

| Entry | Type | Ports | Advanced |
| :- | :- | :- | :- |
| `api.example.org` | Allow | `443` | **Read-only** |
| `*.example.com` | Block | `443` | All methods and paths |
| `packages.example.net` | Block | Empty | Path pattern `^/api/npm/` |

**`api.example.org`.** The work sends `POST` requests to a service on port 8443, and both settings get in the way. A port other than 443 has to be listed, and **Read-only** refuses `POST`, `PUT`, `PATCH` and `DELETE`. After fixing those, check the other bundles on the channel, because an entry with a **Blocked** badge that covers the request can keep the host unreachable.

**`*.example.com`.** The intent was to shut off the whole site. This wildcard blocks subdomains but leaves `example.com` itself out, so that hostname needs its own block. Clear **Ports (optional)** too, because leaving it empty is what blocks every port.

**`packages.example.net`.** A new block covers every method and path until someone narrows it, as the regular expression in **Path patterns (optional)** does here. Nothing else on this host is needed, so remove the pattern. A whole-host block is more dependable than path matching.

**Limits of both blocks.** They cover requests that sandbox commands such as `curl` send through Agent Proxy, in channels the bundle applies to, while Claude acts under its own identity. Web search, for one, falls outside them. For stronger control, also omit these hosts from the network access setting of the environment the sessions run in.